**An app-written `read_file` call and its result**

An app-written `tool_use` block delivers a file's text to Claude as a tool result. Declare a file-reading tool on the first Claude API request, or add it later in a system message, and have your code answer calls to it. After the next user message, append this pair:

```json
[
  {
    "role": "assistant",
    "content": [
      { "type": "tool_use", "id": "toolu_app_agents_md_1", "name": "read_file", "input": { "path": "AGENTS.md" } }
    ]
  },
  {
    "role": "user",
    "content": [
      { "type": "tool_result", "tool_use_id": "toolu_app_agents_md_1", "content": "The file's text" }
    ]
  }
]
```

On preserved thinking models such as Claude Opus 5.6, leave both messages in place. Each new file version gets a new pair with a new `id`.